How much of a Claude Platform organization's limits may go to developers running Claude Code is something admins can cap. The setting is in the Claude Console under Rate limits (`platform.claude.com/spending/rate-limits`). Claude Code usage already has separate rate limiting, and its traffic is held apart from the organization's other API workloads. The place that holds this traffic is the Claude Code workspace.